**Runbook review: operating a Claude API OpenTelemetry destination**

These comments concern a draft runbook for our destination, the OTLP endpoint that receives spans from the Claude API.

**Draft: "Export `ANTHROPIC_API_KEY` before editing the destination."** Reverse this. On the Claude API, if a request to add, change, or delete a destination fails, that variable should be left unset. When it is set, the SDK and CLI send the key rather than your sign-in or token.

**Draft: "Treat every 4xx as an authentication issue."** This is too broad. A 408 or 429 belongs with 5xx: the endpoint was likely overloaded, rate limiting, or erroring. A 4xx other than 401, 403, 404, 408, or 429 suggests the endpoint refused the request, possibly for its size or format.

**Draft: "Network errors: check the endpoint."** Split this by message. Send "TLS failure" to whoever handles TLS, including the certificate. Explain that "Timeout" means a response didn't come in time and "Connection failure" means the API couldn't connect.

**Draft: "Ask Anthropic about retention of delivered spans."** After delivery, our chosen service holds the data outside Anthropic under its own retention and access controls. Spans from the Claude SDK go directly from our environment to our exporter.

**Draft: "Tracing is HIPAA eligible."** Correct this line. API tracing on Claude Platform is not HIPAA eligible. The accurate statement is that HIPAA organizations can export metadata.